**Which environment variable do the Compliance API cURL samples expect?**

*I have both a Compliance Access Key and a Console Admin API key. Can they share one variable in my shell?*

Keep them apart. Anthropic's shell and cURL samples for the Compliance API read `$ANTHROPIC_COMPLIANCE_ACCESS_KEY`, and the Admin API key gets its own variable:

```bash
export ANTHROPIC_COMPLIANCE_ACCESS_KEY=sk-ant-api01-...
export ANTHROPIC_ADMIN_KEY=sk-ant-admin01-...
```

Separate names stop the Admin API key from overwriting the Compliance Access Key when you have provisioned both. To call the Activity Feed with the Admin API key, edit the sample so that it uses `$ANTHROPIC_ADMIN_KEY` wherever it had `$ANTHROPIC_COMPLIANCE_ACCESS_KEY`.